A finance partner at a growing company is asked to get Claude Code costs under control. She finds that some engineers sign in with the company's Team plan, others use the Claude Console, and one group goes through a cloud provider.

Her first step is to sort out who uses which route, because the cost controls available for Claude Code depend on how the organization accesses it. There are three routes: a Claude for Teams or Enterprise plan, the Claude Console, or a cloud provider. On the Console and on cloud providers, usage is billed to the organization per token. Where sign-in methods are mixed, as at her company, each developer is metered according to the method that developer authenticated with. An engineer signed in through the Console therefore generates per-token charges, whatever teammates use.